While writing a decommissioning checklist for a sports-statistics assistant, a developer adds "turn off the encryption key first" for an older Amazon S3 bucket that the team intends to hold on to for now. The line should come out.

The bucket was connected as customer-owned storage for Enterprise Frontier Safeguards (EFS), a beta feature on Claude Platform. For as long as such a bucket is kept, its KMS key must not be disabled or scheduled for deletion. Doing either makes writes to the bucket and reads from it start to fail.

If it has already happened, restore the key. A disabled key is enabled again. A scheduled deletion is canceled before its waiting period of 7 to 30 days ends, and the key is then enabled, since AWS leaves it disabled.